A company's only lawyer hears from HR that a contractor may need to be treated as an employee, and that afternoon a customer formally asks to see the personal data held about him. Anthropic offers a practice-area plugin for Claude for each problem. Employment Legal covers hires, terminations, worker classification, leave deadlines, and investigations, and it drafts policies with state-specific rules built in. Privacy Legal prepares responses to DSARs (data subject access requests) within statutory timelines. It also reviews DPAs (data processing agreements) against the team's playbook, triages privacy and data protection impact assessments (PIAs and DPIAs), and flags gaps between written policy and actual practice. Both belong to the 12 plugins released with "Claude for the legal industry."